**Q: We run three Amplitude projects: web, iOS and Android. Will one set of keys in Claude Tag reach all three, and how are the keys sent?**

One set reaches one project. Amplitude keys belong to a single project, so each credential on the API key route of the Claude Tag Amplitude connector sees only that project's data. For web, iOS and Android you need three key pairs and three credentials, one per project.

Each pair consists of the project's API key and a secret key from the same project. The connector sends them with HTTP Basic authentication: the API key goes in as the username, and the secret key goes in as the password.